**How to put certificate renewal on a timer for a Docker Compose MCP tunnel (Claude Enterprise)**

Follow these steps for an MCP tunnel install that uses the **Setup token** or **Your own CA** option. Only an install that uses your own server certificate skips them; it has no setup component or renewal job, and you renew that certificate yourself.

The server certificate is valid for 90 days. The setup component's `renew-cert` subcommand replaces it once 30 days or less are left, which is the `720h` in the command.

**1. Run the command by hand first.** Substitute your deployment directory, here `/opt/mcp-tunnel`:

```bash
cd /opt/mcp-tunnel && docker compose run --rm -T setup renew-cert --output=dir:/data --renew-before=720h
```

A new install has most of its 90 days left, so the log should contain:

```text
server certificate not yet due for renewal; skipping
```

**2. Schedule it daily.** Cron is one option. The job must run as a user with access to Docker. This crontab entry runs at 03:15, and `page-oncall` stands for your own alerting script:

```text
15 3 * * * cd /opt/mcp-tunnel && docker compose run --rm -T setup renew-cert --output=dir:/data --renew-before=720h || /usr/local/bin/page-oncall
```

**3. Confirm that a failed run raises an alert.** Alerting on failure is part of the scheduling step, whichever scheduler you pick.

**4. Note the other recurring duty.** The deployment's `data/` directory needs an encrypted backup. Take a fresh one after each new CA or token, so that the backup holds the credentials that the install currently uses.